# Rollout plan: Claude Fable 5.1 to Claude Fable 5.2

This plan stages a Messages API migration from `claude-fable-5-1` to `claude-fable-5-2`.

## Stage 1: find history edits

This stage applies when your own code assembles the `messages` array. Claude Fable 5.2 runs a prefix check that rejects thinking blocks sent back after a change to `system`, `tools`, or earlier messages. To expose such changes, run a session with the beta header `thinking-binding-controls-2026-08-01` and `prefix_mismatch_behavior: "drop_block"`. Record `input_transformations` throughout. The stage is complete when each `prefix_binding_mismatch` entry has been fixed.

## Stage 2: review instructions

System prompts, skills, and other instructions written for earlier models need a check before they carry over to Claude Fable 5.2.

## Stage 3: measure again

An effort sweep compares results across effort levels, the setting for how deeply the model thinks. Repeat yours on your own evals with Claude Fable 5.2, and take fresh baselines for cost and latency. If the eval harness replays stored conversations, mind which account it uses. Claude Fable 5.2 thinking blocks produced by a different account are dropped by the API, so each replay must go through the original account or a linked one.

## Stage 4: confirm capacity, then move traffic

The rate limit you know from Claude Fable 5.1 is shared with Claude Fable 5 and doesn't cover the new model. Claude Fable 5.2 is limited separately, so check its limit before sending production traffic. The code change itself is one line in Python:

```python
model = "claude-fable-5-2"
```

On Amazon Bedrock, send an inference profile ID such as `global.anthropic.claude-fable-5-2` to the `bedrock-runtime` endpoint instead.